**Checking a skill's versions from a terminal**

With a skill ID stored in `SKILL_ID` and an API key stored in `ANTHROPIC_API_KEY`, one shell command retrieves the first page of that skill's versions directly from the Claude API:

```bash
curl https://api.anthropic.com/v1/skills/$SKILL_ID/versions \
    -H 'anthropic-version: 2026-10-21' \
    -H "Authorization: Bearer $ANTHROPIC_API_KEY"
```

The first header names the version `2026-10-21`, and the second passes the key after the word `Bearer`. This GET request is the beta List Skill Versions operation.